An attempt that runs too long and a stream that stops delivering data are different problems, so the Anthropic TypeScript SDK handles them with different settings. For the length of each attempt at a Claude API request, the allowance is 10 minutes unless you change `timeout`. For a gap in the data of a stream already in progress, the allowance is 5 minutes unless you change `streamIdleTimeout`, which also accepts `null` to mean unlimited. Values for both are written in milliseconds, so 15 minutes is `15 * 60 * 1000`. Either setting can be a client-wide default or an option on one request.